**I pass the same persona and the same team conventions to Claude Code through system prompt flags every day. Is there a better home for them?**

There are two, one for each kind of content. A persistent persona that you want to switch between and share across a project belongs in an output style. Project conventions that Claude should always follow belong in CLAUDE.md.

Flags such as `--append-system-prompt` remain a good fit for per-invocation instructions, output formatting, or domain context for a `-p` script. In your case, move the persona to output styles and the team conventions to CLAUDE.md, and keep the flags for text that changes between launches.